Fans at a virtual comedy night want to send a thumbs-up to the performer without unmuting. The indie developer behind the venue's app, built on the Zoom Video SDK for Web, needs a way to pass small custom messages between participants.

The Zoom plugin's Video SDK reference uses the command channel for custom messages like reactions. The sender turns an object into a JSON string, and receivers listen for `command-channel-message`, whose payload has `text` and `senderName`. Parsing sits inside try/catch so that a non-JSON message is logged as plain text.

```javascript
const commandClient = client.getCommandClient();

const reaction = { type: 'reaction', emoji: '👍' };
await commandClient.send(JSON.stringify(reaction));

client.on('command-channel-message', (payload) => {
  try {
    const data = JSON.parse(payload.text);
    if (data.type === 'reaction') {
      console.log(`${payload.senderName} reacted with ${data.emoji}`);
    }
  } catch (e) {
    console.log('Non-JSON message:', payload.text);
  }
});
```